**Is there a quick way to check that my MCP gateway handles agent identity tokens from self-hosted Claude Managed Agents correctly, bad ones included?**

Yes, run the `check-gateway` command of `cma-server`. It sends the gateway both valid and invalid agent identity tokens, the short-lived JWTs that name an agent:

```bash
./cma-server check-gateway -config check-gateway.yaml -agent agent_011CYm1BLqPXpQRk5khsSXrs \
  -url https://mcp-gateway.example.com/tickets
```

Pass `-agent` the ID of an agent your gateway allows. The `-config` file is a settings file made for this command, holding copies of the server's `mcp` and `agent_identity` sections, plus `limits.mcp_call_timeout` when the server sets it, with `key_file` adjusted to the local path. When root owns the signing key, run the command with `sudo`.